**Q: Does it matter how many integrations I've connected when I run Research in Claude for marketing benchmarks?**

It does. Research is the Claude feature that investigates a question across your connected tools and online sources, then returns a report with verifiable citations after a few minutes. Having multiple integrations connected gives Research more context to work with, which lets Claude cross-reference your internal knowledge with external market data. For campaign benchmarking, that means Claude can set what your connected tools hold beside the industry figures that it finds online.